**The PDF skill's main guide in the research-agent demo seems to be all Python basics and shell commands. Where would I look for JavaScript options, or for help when something breaks?**

Look in reference.md. The `pdf` skill in the research-agent demo of anthropics/claude-agent-sdk-demos points to that file for three things: advanced pypdfium2 usage, JavaScript libraries (pdf-lib), and troubleshooting guides. The main SKILL.md covers essential PDF operations with Python libraries and command-line tools and lists these pointers under its Next Steps heading. Filling out PDF forms is handled elsewhere, in the skill's forms.md file.